**Q: If Westlaw comes back nearly empty during a launch review, does Claude just fill in the rest from what it already knows?**

It is told not to. The launch-review skill in the product-legal plugin of Anthropic's claude-for-legal GitHub repository has a rule called "No silent supplement." The rule applies when a query to the configured legal research tool returns few or no results for a regime, an enforcement precedent or regulator guidance. That tool may be Westlaw, CourtListener, regulator sites or a firm platform. In that situation, the skill instructs Claude to report what the search found and stop. Claude is not to close the gap with web search or model knowledge unless it asks the user first.